A fresh release promises quicker output, and a team running on the Claude API wants to adopt it. Faster output is one of five reasons to test something new on Claude Platform; the others are fewer calls, shorter time to first token (TTFT), fewer output tokens and less time outside the model. The team first sorts it by what it changes into one of three kinds (request and display setting, loop and output change, or tradeoff), then runs the eval used for every established lever. Until both steps are done, the release is only a candidate.